# Two modes of measuring Claude API cost levers, compared

A cost pass on the Claude API runs in one of two modes, depending on whether outputs can be checked for correctness. The report must say which one ran. Free wins are levers that leave quality alone, such as prompt caching and batch processing. Tradeoffs exchange intelligence for cost and include effort, budgets and model choice.

| | An eval covers the path | No outcome check |
|---|---|---|
| Numbers read | Pass rate and cost per task together | Cost only |
| Free win | Applied, then measured on the eval | Applied and measured on cost; a before/after spot-check of a few real answers can gate it |
| Tradeoff | Kept or reverted on the evidence | Left as an unapplied proposal, whatever a spot-check shows |
| Effort sweep | Full matrix | Same matrix without pass rate |

**With an eval**, each applied lever triggers a re-run for its traffic class. The comparison point is the previously kept configuration, and the original baseline serves the first lever alone. Savings that cost accuracy lead to a revert and a note explaining why.

**Without one**, an effort sweep is still worth offering. For every task, the outputs produced at each effort setting are laid next to each other so that a person can judge quality directly. No grader should be invented to fill the missing column.

Two practices apply in either mode. An application that records no usage should begin logging `response.usage`, a free win in itself that allows later levers to be measured without usage and cost reports. Prompt caching must also be measured on a warm cache, by running the sample in sequence and ignoring the first request. Otherwise the 1.25x cache writes dominate and the lever appears to raise cost.